Two things land at once in a language-learning app: the audio lesson that Claude requested earlier finishes generating, and the learner asks for a vocabulary quiz. The developer's instinct is to send the question first and append the lesson's result.

On a Messages API message thread (beta, header `message-threads-2026-08-12`), the order is the reverse. A late result, meaning an async tool call's result sent on a later turn, goes in the continue request's first message. Within that message it goes before any text. In Python:

```python
new_messages = [{
    "role": "user",
    "content": [
        late_result,  # the async call's result, first
        {"type": "text", "text": "Quiz me on vocabulary."},
    ],
}]
```

Send these messages with `thread={"type": "continue", "previous_message_id": previous_id}`. Correct ordering doesn't prevent a 404 `thread_not_found`, so keep your own copy of the conversation ready to replay.